The fields on a reference inside a Claude API `compaction` block's `tool_changes` (compact-2026-09-04 beta) show how much it covers. With `server_name` alone, it means all tools in that MCP (Model Context Protocol) server's toolset, and the type is `mcp_toolset_reference`. With `server_name` plus the tool's `name` on the server, it means a single MCP tool: `mcp_tool_reference`. With only the `name` the model calls, for a tool declared in `tools` or defined by an earlier `tool_addition` block, the type is `tool_reference`.